"BEFORE THIS COUNTER-NOTICE GOES ANYWHERE" is the heading of the loud gate, a warning shown before delivery in counter mode of the takedown skill in Anthropic's claude-for-legal ip-legal plugin. The gate warns that a DMCA counter-notice is a statement under penalty of perjury and that it also consents to federal court jurisdiction. It calls signing a jurisdiction admission: the signer consents to be sued in federal court in the claimant's judicial district, or designates a district if outside the US.